A customer-care manager receives a weekly list of accounts flagged as likely to cancel, each with a score and nothing about what to do. Eric Pace, Head of AI at Cox Communications, addressed this gap in a June 25, 2026 Q&A with Anthropic when he explained Claude's role in The Cube, Cox's six-layer set of data and AI-generated inferences about customer behavior. A classic machine-learning model can give a churn prediction, meaning an estimate that a customer will leave. According to Pace, Claude adds the layer on top: it extends that prediction, makes it situational and context-aware, and then lays out all the situations in which the churn needs to be treated. His reason was that "churn isn't treated equally in every scenario."